The best transcription latency for a Zoom meeting bot, according to the Zoom plugin's Linux transcription bot guide, comes from forwarding audio while the meeting is happening. The guide's example does this in its audio callback, `onMixedAudioRawDataReceived`, which hands each buffer to the transcription client:

```cpp
transcription_client.send_audio(buffer, buffer_len, sample_rate, channels);
```

Among its key takeaways, the guide names this practice as streaming audio in real time.